Setting an organization's allocation for a seat tier to 0 in Claude for government stops the organization from placing people on that pooled tier, but it doesn't hide the tier from the organization's owners. After the tenant administrator saves the 0, the owners find it among the tiers that the organization has no seats on.